The IPGeolocation.io MCP Server supports both free and paid API plans. This is stated in its listing in the Claude marketplace on claude.com, where the plugin appears as the official MCP server from ipgeolocation.io, with 16 tools for tasks such as IP geolocation, timezone conversion and user-agent parsing.